**The `/v1/vaults` path in the Claude API's beta Vaults API**

`/v1/vaults` is the path for two operations in the beta Vaults API of the Claude API, and the HTTP method determines which one runs. A POST request performs Create a Vault, and a GET request performs List Vaults.

```
POST /v1/vaults
GET /v1/vaults
```

Neither path includes a vault identifier, unlike the endpoints that act on a single vault.